**How to set up two Python clients: one with the fallback middleware, one without**

Some applications want the Claude SDK to retry refused requests automatically, yet also have a few calls that must stay out of that retry path. The automatic part is client-side fallback, a beta SDK middleware that resends a refused Messages API request to the next model in a list you supply. Since it is attached to the client, it covers every beta Messages call that client makes. A second, plain client is the way to exempt a call.

```python
from anthropic import Anthropic, BetaRefusalFallbackMiddleware

retrying_client = Anthropic(
    middleware=[BetaRefusalFallbackMiddleware([{"model": "claude-opus-4-8"}])],
)
plain_client = Anthropic()

response = retrying_client.beta.messages.create(
    model="claude-opus-5-5",
    max_tokens=1024,
    messages=[{"role": "user", "content": "Explain how SQL injection is prevented."}],
)
print("Served by", response.model)
```

**Step 1: move requests that set `fallbacks`.** Sending that parameter through `retrying_client` raises an error. Route those requests through `plain_client`.

**Step 2: move Resumable Messages traffic.** The middleware can't run together with `resumption` turned on, and it can't run with the automatic resume in the SDK helpers either. A call path that relies on either one shouldn't use `retrying_client`.

**Step 3: leave Managed Agents code alone.** Client-side fallback supports only the Messages API, on select models. A refused turn in Managed Agents needs its own handling.

**Step 4: record which model answered.** When Claude Opus 5.5 declines in the code above, the retry to Claude Opus 4.8 is an additional request charged at Claude Opus 4.8's prices, not Claude Opus 5.5's. The refused request is sometimes billed too. Logging `response.model` for calls on `retrying_client` shows whose rates applied to the answer.